Rosa runs infrastructure for a logistics firm. Her team has shut down an internal MCP server that was reached through a tunnel, and she wants that tunnel taken out of service from her existing admin script.

The Claude Admin API has a beta endpoint for this, Archive Tunnel. She sends a POST request with the tunnel's ID in the `tunnel_id` path parameter:

```
POST /v1/organizations/tunnels/{tunnel_id}/archive
```

Two warnings apply. Archival is irreversible, so Rosa should confirm that the ID belongs to the tunnel she means to retire before sending anything. The endpoint is also deprecated: `/v1/tunnels` on the Claude API supersedes it, and it will be removed after a migration window. Her existing script can use it for now, but new integrations should use `/v1/tunnels`.